**Reading tool names: the get and list pattern in Pi Security's Claude plugin**

Of the 21 tools in the Pi Security plugin for Claude, all but `whoami` start with `pi_`. After the prefix comes a subject, such as a design review, finding, gatekeeper item, knowledge base, remediation plan, playbook, report or threat model, and the name closes with a verb. The most common arrangement pairs a singular name ending in `_get` with a plural name ending in `_list`.

Findings show the pattern in its simplest form, with exactly two tools: `pi_finding_get` and `pi_findings_list`.

The four gatekeeper tools repeat it twice. Issues have `pi_gatekeeper_issue_get` and `pi_gatekeeper_issues_list`. Pull requests, shortened to "pr" in the names, have `pi_gatekeeper_pr_get` and `pi_gatekeeper_prs_list`.

Design reviews also number four tools, but only half of them belong to the pair. Alongside `pi_design_review_get` and `pi_design_reviews_list` stand two names that end in `_create`: `pi_design_review_markdown_create` and `pi_design_review_url_create`.

Threat models have three tools. The pair is `pi_threat_model_app_get` and `pi_threat_model_apps_list`, and the third is a second get tool, `pi_threat_model_app_section_get`, which has no list counterpart among the plugin's tools.

Across these four groups there are five `_list` tools and six `_get` tools. The plural always falls on the word just before `_list`: reviews, findings, issues, prs and apps. Together with the two design review create tools, they make up 13 of the plugin's 21 tools.